**`MCP_INSPECTOR_SECRET_KEY_FILE`**

`MCP_INSPECTOR_SECRET_KEY_FILE` points the MCP Inspector Docker container to a file holding the key that encrypts its `secrets.json` store, for example `-e MCP_INSPECTOR_SECRET_KEY_FILE=/run/secrets/mcp_inspector_secret_key`. It is the recommended way to hand over the key. Passing the key itself with `-e MCP_INSPECTOR_SECRET_KEY=…` leaves it readable by anyone who can run `docker inspect` or `docker exec`. Supply the same key on every run of the container.